Priya manages the engineering team behind an insurance company's support assistant, which sends each request through a router to several specialist subagents. A developer has just scored the unchanged system, and Priya wants one message she can act on rather than a folder of results.

Anthropic's single agent loop kit (GitHub repository anthropics/single-agent-loop-kit) gives her that. The kit helps move a multi-agent system toward one agent loop, and its Step 1: Baseline closes with a check-in to the person, written in the layout set out in the skill's `SKILL.md`. The check-in has three parts. Found reports what the baseline run showed and what the eval misses. Recommend proposes the first change, or extra eval tasks when chains of agents are uncovered. Need asks a single question. Priya reads the three parts in order and gives one answer before any change to the system begins.